Aisha manages IT for a small architecture firm that stores project drawings in S3. A contractor created an AWS user for Claude and sent her two strings, and she isn't sure whether that is everything she needs.

She is setting up a Claude Tag custom connector with the **AWS SigV4** credential type, which serves AWS service APIs. The form asks for four values:

| Field | Value |
| :- | :- |
| Access key ID | The IAM user or role access key, for example `AKIAIOSFODNN7EXAMPLE` |
| Secret access key | The matching secret access key |
| Session token | Optional; needed only for temporary credentials from AWS STS |
| Allowed websites | The AWS service endpoint host, such as `s3.us-east-1.amazonaws.com` or `lambda.us-east-1.amazonaws.com` |

If her two strings are a long-lived key pair, she leaves **Session token** empty and enters the S3 endpoint host for her region. The credential is sent only to the hosts she lists.